Mei is writing a handover checklist for the colleague who will link the company's payments account to Claude while she is on leave. She wants to list every value to gather in advance, and she has penciled in an account ID, a hostname and a password.

The list can be much shorter. The connect form for the Stripe connector in Claude Tag has two fields:

| Field | Value |
| :- | :- |
| Claude's secret key | The key from Stripe |
| Allowed websites | `api.stripe.com` (preset) |

Because **Allowed websites** comes preset, the key is the one thing her colleague has to bring. It should be a restricted key with read-only resource permissions, not the account's full secret key. The form appears after going to **Organization settings > Claude Tag > Claude's connectors**, clicking **Add**, and selecting **Stripe**. Clicking **Connect** saves it.